**I need to send an announcement to everybody in our Claude for Government tenant, and a separate note to just one organization. How do I get the addresses?**

As a tenant administrator, go to the Organizations page in Claude for Government and click **Copy user email addresses** at the top. A page opens with email addresses listed for the whole tenant and for each organization separately, so it covers both of your messages: take the tenant-wide list for the announcement and the single organization's list for the note.

Deactivated users are excluded from these lists. Everyone else is included.